Picture a catalog job in which Claude looks at product photos, calls a tool and reuses a cached prompt. All three capabilities carry over to batch processing, as do most Messages API features. The job would stop qualifying if its requests included the wait tool or a `tool_result` carrying `status`, because those are async tools, and the Message Batches API doesn't permit async tools in a batch request.